**Q: What was Dynasty's airplane line about Claude for Financial Advisors?**

Dynasty's quote in Anthropic's announcement of Claude for Financial Advisors, a suite of connectors and workflow skills for advisors, reads: "Anthropic is the engine, Dynasty is the plane, and the advisor is always the pilot." The flight metaphor continues with Dynasty saying that it builds the plane so advisors can fly it at scale and safely, without ever touching the machinery underneath. Dynasty described the result this way: advisors are given their time back rather than another dashboard. The same quote called this the moment when the industry stops adapting to AI and starts running on it.